"Want changes, or should I queue it?" is the question Claude is told to put to a business owner at the end of a drafted outreach sequence. Just above it sits a short summary of the message count, the recipients, the sending account, the number of days and any contact-confidence warnings. With made-up names, it looks like this:

```
4 messages to Dana Whitfield (dana.whitfield@ridgelinepg.com — verified),
from ray@okonkwomechanical.com, over 21 days.
```

That summary is the "Before this sends" block in the output template of the outreach-composer skill, in Anthropic's Small Business plugin.